**One continuous piece of work, several list entries**

What a Claude Enterprise user regards as a single stretch of work can be spread over several entries in the Compliance API's list of sessions on users' machines. The user may have cleared the context partway through or opened a fresh conversation. A Claude Science user may have carried one conversation across certain app updates, which yields two sessions. These splits are expected and are not a capture fault. A local session record maps to one client session ID.